Cursors issued by the local session messages endpoint of the Claude Platform Compliance API carry two limits. The endpoint is `GET /v1/compliance/apps/sessions/local/{session_id}/messages`, and it serves the transcript of a session that runs on a user's machine. The first limit is scope: a `page` cursor is bound to the session and the `order` for which it was issued. The second is time: the cursor expires 24 hours after the walk began, a walk being one pass through the pages. Breaking either limit returns a 400 `invalid_request_error`.